**Two identical IDs in one deletion response**

After a pending organization invite is deleted with the Claude API, the same invite ID shows up twice in the response body:

```json
{
  "id": "invite_015gWxCN9Hfg2QhZwTK7Mdeu",
  "invite_id": "invite_015gWxCN9Hfg2QhZwTK7Mdeu",
  "type": "invite_deleted"
}
```

The two values always match. The field to read is `invite_id`, since the beta Delete Invite endpoint marks `id` as deprecated and names `invite_id` as its replacement.